**Where do `bytes` values matter in the `anthropic` 1.x upgrade?**

*Old habit: I call `.encode()` on lots of things before handing them to a client. Which spots should I revisit when moving the `anthropic` Python SDK off 0.x?*

Revisit two places. The first is the `body=` argument on `client.get`, `post`, `put`, `patch` and `delete` calls. It needs review when its value is `bytes`, whether written as a `b"..."` literal, produced by `.encode()`, or held in a bytes variable.

The second is header maps: `default_headers`, `extra_headers` and `ANTHROPIC_CUSTOM_HEADERS`. Check those for `bytes` values, and while they are open, check for duplicate casings, meaning the same header name written twice with different capitalization. A bytes variable won't show up in a search for `b"` or `.encode()`, so search for `body=` and follow each value back.